**A Go command-line tool that should print its Claude spans**

A small Go utility calls Claude and has no tracing at all. Printing spans requires the OpenTelemetry SDK and a console exporter, fetched in one command:

```bash
go get go.opentelemetry.io/otel/sdk go.opentelemetry.io/otel/exporters/stdout/stdouttrace
```

The spans themselves come from the Anthropic Go SDK, which should be at its latest version. Its path ends in `/v2`:

```bash
go get github.com/anthropics/anthropic-sdk-go/v2@latest
```